A department head planning a retreat wants her faculty to think beyond next year's grant. She needs one exercise that gets people naming ambitious goals.

The "I Can't Imagine" Test could serve. It is Intuition Pump #3, one of the ideation prompts in the scientific-problem-selection skill of Anthropic's Bio-Research plugin. The scientist completes this sentence: "I can't imagine a future in which we don't have ____, but it doesn't exist yet." The skill offers four examples. One is the ability to design highly efficient enzymes as we design other proteins, and another is the ability to deliver genome editing payloads to any cell type in vivo. The remaining two are 3D tomographic imaging of live cells at molecular resolution and proteome-scale sequencing with the throughput of RNA-seq. Its question for the user is, "What capability seems inevitable but doesn't exist yet in your field?"